**Fields on join request activities**

The activities `org_join_request_created`, `org_join_request_dismissed`, `org_join_request_instant_approved` and `org_join_requests_bulk_dismissed`, returned by `GET /v1/compliance/activities` in Anthropic's Compliance API, define no type-specific fields. Each object carries an `actor` and five optional fields: `type`, `id`, `created_at`, `organization_id` and `organization_uuid`. The two organization fields are strings that can also be null. The `type` field defaults to the activity's own name, for example `org_join_request_dismissed`.